An administrator running Claude Desktop in third-party (3P) mode has to tell the app which backend handles inference. Eight choices exist: `anthropic`, `anthropicAws`, `anthropicGoogleCloud`, `bedrock`, `foundry`, `gateway`, `mantle` and `vertex`. Whichever one fits goes into a single enum setting, which both picks the backend and turns third-party mode on. That setting has been supported since version 1.2581.0, appears in the app as "Inference provider", and is written in managed configuration as `inferenceProvider`.